`load_data` on the Python class `SummaryIndexedVectorDB`, from the Claude Cookbook retrieval augmented generation (RAG) guide published July 2, 2024, makes two checks before it embeds anything. If embeddings and metadata are already in memory, it returns at once. If the pickle file at `self.db_path` exists, it restores the database with `load_db()` and returns. Only when both checks fail does it open the data file and call Voyage AI.

```python
if self.embeddings and self.metadata:
    print("Vector database is already loaded. Skipping data loading.")
    return
if os.path.exists(self.db_path):
    print("Loading vector database from disk.")
    self.load_db()
    return
```